Calls to `AskUserQuestion`, the tool that asks a user for decisions as questions with concrete options, need no "Other" entry from the caller. The tool appends a free-text option to each question's options automatically. For that reason the claude-api skill's `latency-optimize` workflow supplies only its two to four concrete choices per question, such as candidate cost limits, and adds no catch-all option of its own.